**Why the job-post-builder skill reaches DocuSign through a browser**

Anthropic's Small Business plugin, kept in the GitHub repository anthropics/knowledge-work-plugins, includes a skill called job-post-builder that works in numbered phases. In Phase 6 it can route a finished offer letter to DocuSign for signature. The step is conditional: it runs only when the user chose DocuSign back in Phase 1. When it does run, the skill uses Claude in Chrome to drive the DocuSign user interface, so the business owner does not have to operate DocuSign by hand.

The choice of a browser over the DocuSign API follows from a limitation that the skill's routing reference describes. By its account, the API will take a document from only two places: a template that already exists in the account, or a URL that it can fetch without credentials. It does not accept file uploads. A newly written offer letter would therefore have to be hosted at a publicly reachable address to satisfy the connector. The skill rules this out "at any convenience," because the letter names a person and states their pay. In the browser flow the file is uploaded from the user's own logged-in session, and nothing is ever published.

One hard rule governs the phase. The envelope, which is the DocuSign item holding the letter, its recipients and its signature fields, is saved as a draft and never sent. Phase 6 does not move past "Save as draft" unless the user explicitly confirms that they have reviewed the envelope and want it sent. The skill gives its reason directly: "An offer letter reaching a candidate before the owner has read it is not recoverable."